"Try It Out: Next Token Prediction" is Lesson 5 of 13 in "AI Capabilities and Limitations", a course on Claude Academy. Its listed duration is 5 minutes. The lesson before it is "Next Token Prediction", which belongs to the same section, and the lesson after it is "Knowledge", which opens the following section.